**Q: A teammate's pull request fixes a crashing sandbox worker by injecting the environment key, since the error mentions it. Approve?**

Reject it. A sandboxed Claude Managed Agents (beta) worker that has no usable secret and no environment key exits with that error and runs no tool calls, and an older worker exits the same way. The key gives access to every session in the environment, and the agent's commands can read the worker's environment variables.

Ask for two checks instead:

1. The worker is at least `ant` CLI 1.32.0 (1.33.0 to use memory stores), Python SDK 1.5.0, TypeScript SDK 0.125.0, or Go SDK 1.72.0.
2. The work item's secret, which Anthropic issues for the session, reaches the sandbox, for example as `ANTHROPIC_WORK_SECRET`.